Running `/sandbox` in Claude Code turns Bash sandboxing on for one project only and saves the chosen mode in that project's `.claude/settings.local.json`. Someone who wants Claude's shell commands sandboxed across their projects needs a user-level setting. The file to edit is `~/.claude/settings.json`, and the key is `sandbox.enabled`:

```json
{"sandbox": {"enabled": true}}
```

Claude can make this edit if you ask it to. The sandbox restricts the folders that shell commands write to and the hosts they reach, but it should not be treated as a security boundary.